An administrator at a media conglomerate on Claude Enterprise is handed a key that has no organization of its own. She copies a colleague's plugin lookup command, which names only the plugin and the version, and wants to know whether it suits her key unchanged.

It needs one addition. In the Get Plugin Version endpoint of the Claude Plugins API, the `organization_id` query parameter is optional in general, but a key with no organization of its own must always pass it. The value is the organization's UUID or its `org_`-prefixed ID, and anything else returns a 400:

```bash
curl "https://api.anthropic.com/v1/organizations/plugins/$PLUGIN_ID/versions/$VERSION?organization_id=$ORG_ID" \
    -H 'anthropic-version: 2026-10-21' \
    -H "Authorization: Bearer $ANTHROPIC_API_KEY"
```

Requests from such a key count toward the parent organization's limit of 300 requests per minute.